**Who can script changes to a Claude Tag Bundle's domains**

Only a Claude Enterprise organization can add, read, update or delete a Bundle's domain entries (its allow and block rules for requests) programmatically. The caller authenticates with an Enterprise Admin API key and also sends the Claude Tag API headers. The interface for this work is the Claude Tag API, which has beta status and is identified by the beta header value `experimental-claude-tag-2026-10-21`.